SEP-2484 is a Process SEP (a numbered proposal) for the Model Context Protocol (MCP). It was created on 2026-03-27 and has reached Final status. It supersedes SEP-1627, the earlier proposal titled Conformance Testing. In replacing it, SEP-2484 accepts the MCP conformance repository as the canonical home for conformance tests, which express the specification's normative requirements as executable assertions. It also gives that repository a formal role in the SEP lifecycle. A Standards Track SEP that changes observable protocol behavior needs a conformance scenario merged there before it can move from `Accepted` to `Final`.